**How to catch three recurring problems in a helical miniprotein panel early**

The Binder Gauntlet back-tests (`backtests.md` in Anthropic's anthropics/life-sciences repository) identify three issues that recur in helical de novo binder panels. Each costs a redesign when found at the end and nothing when found at round one.

1. **Look for Trp or Tyr.** Routine concentration measurement by absorbance at 280 nm does not work on a sequence with neither residue, and de novo helical designs often lack both. All 24 public reference proteins have at least one; even the faintest, the anti-HER2 DARPin, absorbs 0.23 at 1 mg/ml. Fix the gap at round one, before it becomes a nuisance at expression.

2. **Locate labile Asn/Asp motifs.** Find each Asn-Gly, Asn-Ser, Asp-Gly and Asp-Ser site and check whether it lies in the predicted interface, where its modification risk touches binding. Among the 15 references with a complex structure, 4 of 31 such sites (13%) were in the binding interface. Stress-test interface sites first, or design them out while doing so is cheap.

3. **Separate alanine from hydrophobic surface.** Kyte–Doolittle scoring treats alanine as hydrophobic, and the surface measures exclude it. An alanine-rich design can top every reference on GRAVY (mean hydropathy) or on the 7-residue hydropathy window and still fall within range on hydrophobic surface. Report both, state which residues drive the sequence number, and leave the decision to a solubility assay or a dedicated aggregation predictor.

The back-tests ran none of the dedicated predictors Aggrescan3D, NetSolP, CamSol and TANGO, because a customer must check their terms before sending proprietary sequences. CamSol is a web server whose terms exclude such sequences, and TANGO carries an academic licence. Until these tools appear in your `TOOLS.md`, the file that tells Claude how to call each tool, the sequence-window heuristic stands in. NetMHCIIpan, for T-cell epitope load, has an academic licence and was not run either.